**Q: A colleague showed me a Cowork project with one central chat that starts parallel threads. Our third-party install of Claude Desktop has nothing like it. What am I missing?**

That central chat is a project's main chat, and it is off by default. Claude Desktop v18.57950.1 (2026-12-08) added the `projectCoordinatorEnabled` key for third-party (3P) deployments. Setting it to `true` gives Cowork projects a main chat: people ask for what they need, and Claude starts threads that work at the same time and reports back.

Some computers got version 18.57950.0 first. With the key off, main chats from 18.57950.0 can still be read, but they take no new messages.